**Delegation as the Organizing Idea of Claude Cowork**

The Claude Academy course "Introduction to Claude Cowork" rests on one claim: Claude Cowork goes beyond chat and allows a person to delegate real work to Claude. Everything else in the course builds on that claim. Among the next steps it proposes to a new user are setting up memory, scheduling a task, and running Cowork in the cloud, and each one supports delegation in a different way.

*Memory.* There are two ways to set up memory in Cowork. One is to write a global instructions block, and the course suggests five sentences as the length for a first attempt. The other is to create a project for a stream of work that the person is already involved in.

*Scheduling.* Some deliverables come back again and again. Cowork lets a user schedule a task, which puts a recurring deliverable on a cadence. A report that is due every week is the kind of deliverable that fits.

*The cloud.* Cowork can also run in the cloud. This capability is in beta and is available only on eligible plans, so not every user has it. Where it is available, a person can hand off a task from their phone, which is useful when something comes to mind off-hours.

The course presents these as exercises to pick from, and it asks the learner to choose one and do it within the week. Memory counts as one option. Scheduling a task or running Cowork in the cloud counts as another, and either half of it completes the exercise.